# Questions and answers: what to build after the ElevenLabs <> Claude voice assistant

**What does the cookbook suggest building next, and when?**
The ElevenLabs <> Claude cookbook, kept in `third_party/ElevenLabs` of anthropics/claude-cookbooks, teaches a low-latency voice assistant that uses ElevenLabs for speech and Claude for replies. Once a developer is comfortable with it, the cookbook offers six ideas: Meeting Note-Taker, Language Learning Tutor, Interactive Storyteller, Hands-Free Coding Assistant, Voice-Activated Smart Home and Personal Voice Journal.

**Which idea uses more than one voice?**
That is the Interactive Storyteller. It is a choose-your-own-adventure game with a different voice character for each role, in which Claude tells the story and reacts to choices that the player speaks aloud.

**Is there one aimed at programmers?**
The Hands-Free Coding Assistant is. A developer talks through code changes, bugs or features without taking hands off the keyboard. The cookbook calls it "Perfect for rubber duck debugging or pair programming solo."

**How does the smart home idea differ from basic voice control?**
Simple on/off commands give way to natural conversation. In the Voice-Activated Smart Home, someone controlling home devices can ask a complex question, and the cookbook's example is "Is it cold enough to turn on the heater?"

**What would Claude do in the journal project?**
The Personal Voice Journal is a daily journal kept by speaking. The cookbook gives Claude three jobs in it: sorting entries by theme, following the user's mood over time, and bringing up relevant past entries when the user needs them.